The **Custom tier** badge sits on the **Rate limits** page of the Claude Console (`platform.claude.com/spending/rate-limits`). For Claude Models on Google Cloud (Anthropic managed), it reads the same for every organization, whichever usage tier the organization is on. Seeing it is expected and doesn't point to a special arrangement. It also can't be used to work out whether the organization is on Start, Build, Scale, or another tier.